Customer-managed encryption keys (CMEK) change what a move from Claude Opus 5.5 to Claude Fable 5.2 involves. In an organization that uses them, Claude Opus 5.5 supports structured outputs and Claude Fable 5.2 does not. Every request being moved needs `strict: true` and `output_config.format` taken out, and the application's own code then has to validate what the model returns.